**Is there a recorded session on how a large investor uses Claude for financial work?**

Yes. Anthropic and British Columbia Investment Management Corporation (BCI) presented a webinar titled "Transforming Financial Analysis at scale: How BCI leverages Claude's Financial Analysis solution," which is offered on demand. Its subject is how AI tools such as Claude's Financial Analysis Solution are changing investment research and financial modeling, a change that Anthropic's description calls "revolutionizing." The featured speakers were Nicholas Lin, Head of Product for Financial Services at Anthropic, Ally Mueller of Anthropic's GTM team, and Ben Letalik, Senior Director, Digital Transformation & Innovation, at BCI. Anthropic describes the session as combining product innovation with implementation strategies from the field.